**Proofreading a preview that lives on a laptop**

A website builder for restaurants wants an agent to proofread menus before launch. The preview runs on the developer's machine, so the developer tries `localhost`, then `127.1`, then `preview.internal` as permitted sites. Each attempt is rejected.

In Claude Managed Agents (beta header `managed-agents-2026-04-01`), the `web_search` and `web_fetch` tools run on Anthropic's servers, not in the session's sandbox. Their `allowed_domains` and `blocked_domains` lists both refuse:

- IP addresses in any form: IPv4, IPv6, bracketed, or numeric shorthand like `127.1`
- single-label names such as `intranet`
- `localhost`
- hosts ending in `.localhost`, `.local`, `.internal`, `.localdomain` or `.invalid`

The response is a 400 `invalid_request_error`. A list item has to be the site's domain name, so the preview needs a host under a full domain:

```python
{"name": "web_fetch", "allowed_domains": ["preview.example.com"]}
```